A network administrator named Tom is asked to let a team chain their agent's proxy behind his gateway, which decrypts traffic with an internal certificate authority. He asks what his side must do and what it will see.

The team uses `srt-proxy` from Anthropic Sandbox Runtime with `--parent-proxy`, which makes Tom's gateway the parent. The parent must block private addresses, because it is given the host's name, and srt-proxy neither resolves nor checks that name.

Certificates are verified on both hops. `NODE_EXTRA_CA_CERTS` must therefore hold any private authority that the parent uses, whether for its own listener or to decrypt traffic.

There is one more consequence. The decider, the separate process that approves each request, can attach credentials before the request leaves. A parent that decrypts sees those credentials.